**Design note: `query()` or `ClaudeSDKClient` in the Claude Agent SDK (Python)**

The SDK offers two entry points, and the tools that the agent uses point to the right one.

The stateless `query()` function fits a one-off call that relies on built-in tools. Read, Edit, Bash, Grep and others ship with the SDK and are enabled by listing their names in `allowed_tools` on `ClaudeAgentOptions`.

`ClaudeSDKClient` is the choice once custom tools come in through `create_sdk_mcp_server`, which bundles them into an in-process MCP server. The client keeps a persistent transport, and that transport handles the MCP handshake. Built-in and custom tools can share one list, as in `allowed_tools=["Read", "Grep", "mcp__expense__check_policy"]`.

For code ported from the OpenAI Agents SDK, the client takes the place of `await Runner.run(agent, msg)` and `result.final_output`. Instead of one returned object, it gives you a stream:

```python
messages = []
async with ClaudeSDKClient(options=options) as client:
    await client.query(msg)
    async for event in client.receive_response():
        messages.append(event)
answer = messages[-1].result
```

In this snippet `options` is a `ClaudeAgentOptions` value and `msg` is the user's text. The stream yields these event types:

| Event | Contents |
|---|---|
| `SystemMessage` | Metadata from session initialization |
| `AssistantMessage` | Text blocks or tool-use blocks |
| `UserMessage` | Tool-result blocks |
| `ResultMessage` | `.result`, `.usage`, `.total_cost_usd` |

Despite its name, `UserMessage` in this stream carries the output of tools. Events arrive in order as they happen, so each tool call and text block is visible during the run. `ResultMessage` always comes last, which is why the final list element holds the answer.